Access is the Claude Enterprise rollout decision about which groups get which products and connectors. In the Claude Academy example, the company Pluto gives Claude chat and Claude Cowork to every group and gives Claude Code to Engineering and Platform first. Connectors are scoped per group. The regulated payments-eng group is treated more cautiously: it waits for Claude Code until visibility reporting is in place, and its connectors are read-only. Holding these back protects Pluto's no-escalation constraint without significantly impacting adoption.